Five people are in a book-club call, a sixth may join, and hobbyist developer Samir needs the tiles to share the window evenly at any count.

`VideoCanvasManager::UpdateLayout()` in the Zoom plugin's Video SDK example for Windows computes a grid. It reads the parent's client area with `GetClientRect`, and counts the self window (if there is one) plus the remote windows as `totalVideos`. It returns early when that count is zero.

```cpp
RECT parentRect;
GetClientRect(m_parentWindow, &parentRect);

int totalVideos = (m_selfVideoWindow ? 1 : 0) + m_userWindows.size();
if (totalVideos == 0) return;

int cols = (int)ceil(sqrt((double)totalVideos));
int rows = (int)ceil((double)totalVideos / cols);

int cellWidth = (parentRect.right - parentRect.left) / cols;
int cellHeight = (parentRect.bottom - parentRect.top) / rows;
```

Columns are the square root of the count rounded up, and rows are the count divided by columns, rounded up. Five videos give three columns and two rows of equal cells.